**Three changed lines for a Java model listing with a beta**

Sending a beta header while listing Claude models from Java takes three edits on API version `2026-10-21`: two imports and the receiver of `list`. The old imports from `com.anthropic.models.models` cannot stay, because the builders there lost `addBeta` and `betas`. Take the page class and the params class from `com.anthropic.models.beta.models`, and replace `client.models()` with `client.beta().models()`.

```java
import com.anthropic.models.beta.models.ModelListPage;
import com.anthropic.models.beta.models.ModelListParams;

ModelListParams params = ModelListParams.builder().addBeta(beta).build();
ModelListPage page = client.beta().models().list(params);
```